Priya's partner rewrites any draft that doesn't match how the firm cites cases and heads its arguments. She wants Claude's brief sections to survive that review, so she looks at what Anthropic's claude-for-legal litigation-legal plugin learns during setup.

Part C of the firm-associate path in the `/cold-start-interview` skill asks for two seed documents, which are examples Claude learns from. One is the case theory memo, if one exists. The other is a prior brief in house style from any case, the best one she has. From that brief Claude extracts citation format (Bluebook, ALWD or local rules), section structure, heading conventions, tone (aggressive or measured) and length norms. These feed `/brief-section-drafter`, so future brief sections are drafted in the firm's extracted citation format, heading structure and tone instead of a generic template.